**Why an entry in a Claude Code subagent's `tools` list failed**

A misspelling like `Grpe`, meant as `Grep`, corresponds to no tool name, and Claude Code labels it unrecognized. A genuine tool that subagents aren't able to use gets the label not available to subagents. A correct entry with nothing behind it at the moment is reported as having matched no tools in this session, which covers `mcp__github__*` while no GitHub MCP server is connected and `Agent` at the subagent depth limit. These labels appear in the "Agent would be spawned with zero tools" refusal, shown when all entries fail.